**command-development skill (plugin-dev toolkit)**

The command-development skill belongs to plugin-dev, Anthropic's toolkit for building Claude Code plugins. It is used for creating slash commands, defining command arguments and organizing a plugin's commands. The skill explains slash command structure and its markdown format, and the YAML frontmatter fields `description`, `argument-hint` and `allowed-tools`. Further topics are dynamic arguments and file references, bash execution for context, and command organization and namespacing.